# Decision guide: acting on one skill version in the Claude API

Two questions lead to the right skill version endpoint in the Claude API, which has four of them.

**First, does the task concern one specific version of a skill?**

If it does not, the path is `/v1/skills/{skill_id}/versions`. On that path, POST is the create operation and GET is the list operation.

If it does, the path is `/v1/skills/{skill_id}/versions/{version}`. This path takes two path parameters, which are the values written in braces: `skill_id` identifies the skill, and `version` identifies the version of that skill. Continue to the second question.

**Second, should that version be read or removed?**

To read it, call Get Skill Version, which retrieves the single version that the two parameters identify:

```
GET /v1/skills/{skill_id}/versions/{version}
```

To remove it, call Delete Skill Version, which deletes the single version that the two parameters identify:

```
DELETE /v1/skills/{skill_id}/versions/{version}
```

Get and delete share a URL, and only the HTTP method separates retrieving a version from deleting it.

| Task | Method | Path parameters |
|---|---|---|
| Create a version | POST | `skill_id` |
| List versions | GET | `skill_id` |
| Get a version | GET | `skill_id`, `version` |
| Delete a version | DELETE | `skill_id`, `version` |

GET is the one method that appears twice in the table. With a path that ends in `/versions` it lists, and with a path that ends in `/versions/{version}` it fetches one version.